**A "not found" message for a file you know you uploaded**

When the Claude API answers with a message such as "File `file_011CNha8iCJcU1wXNR6q4V8w` not found.", the ID may be wrong, but lack of access gives the same result. Files API uploads are scoped to the workspace they were uploaded in, so check the workspace as well as the `file_id`. The response is a 404 with `"type": "error"` at the top level and a `request_id`. Its nested `error` object carries the message and `"type": "not_found_error"`.